The Admin API is mostly not offered on Claude Models on Google Cloud (Anthropic managed), where access control is handled with Google Cloud IAM. The predefined roles are `roles/claude.admin`, `roles/claude.user` and `roles/claude.viewer`, and only the first can open the Claude Console. That Console is entered from the Google Cloud console. For a task that can be done either in the Console or through the API or the `ant` CLI, the API or `ant` is the route to take.